**If we deploy something we built with Claude on Netlify Enterprise, we'll still have to configure the infrastructure ourselves, won't we?**

Not according to Anthropic's description, which says Netlify Enterprise helps teams take what they build with Claude from prototype to production with no infrastructure to configure. It deploys apps, sites and agents to a global edge network, with preview URLs on every change. SSO (single sign-on), role-based access and audit logs are included. Netlify Enterprise is listed on Claude Marketplace, where teams find partner tools and services for Claude, and was announced there on November 4, 2026 as development infrastructure.